# Troubleshooting: messages that block a plugin submission to Anthropic's directory

These messages appear in the developer portal at claude.ai/directory/manage while you submit a plugin from GitHub.

**Daily submission limit reached**
Your organization has created 10 submissions within a 24-hour period, which is the maximum. Saved drafts and withdrawn submissions count toward the 10.

**Already submitted by another organization**
The portal refuses **Submit for review** because a different organization has already submitted the same repository and folder. If your organization owns the repository, email `directory@anthropic.com`. If the earlier submission is one you made through the Claude Console form, move that submission to the developer portal.

**GitHub isn’t connected for this Claude organization**
Select **Connect GitHub** in the message, then repeat the action.

**The connected GitHub account can’t push to this repository**
Your account lacks write access. A repository admin can grant it, and you can then try again.

**The Claude GitHub App can’t reach this repository**
This concerns private repositories, which the portal can read only through the Claude GitHub App installed on the repository and connected to your Claude organization. Use the **Install the Claude GitHub App** link shown with the message, then validate again.

**Couldn’t find that repository, branch, tag, or commit**
For a private repository, before you agree to upload its source to Anthropic, this is all that **Validate** shows while your GitHub account isn't connected, can't see the repository, or can't push to it. The portal won't confirm a private repository's existence to someone who can't see it, so check your connection and access as well as the spelling.